**Managing agents through the Claude API**

To make a new agent, the Claude API beta reference specifies `POST /v1/agents`; to see existing ones, `GET /v1/agents`. Reading a single agent means a GET to `/v1/agents/{agent_id}`, while changing it means a POST to that same path. Archiving is handled by `POST /v1/agents/{agent_id}/archive`. For the versions of an agent, the request is `GET /v1/agents/{agent_id}/versions`, named List Agent Versions.